One incorrect threshold or deadline recorded at setup would carry into all later output, because the plugin's commands read from the CLAUDE.md configuration file where it was written. Stopping a wrong fact before it lands there is therefore ranked among the highest-leverage moments in the product. That assessment is made by the cold-start-interview skill of employment-legal, a plugin in the anthropics/claude-for-legal repository, as its reason for having Claude verify legal facts during the interview.